Where is the agreement? That is what a backend developer at a fleet-maintenance software firm asks after an afternoon of searching. His approved company wants to extend Anthropic's safeguards to trucking customers, and its traffic runs on Claude Platform on AWS.

The terms for Enterprise Frontier Safeguards (EFS) are reached from the Claude Console, and accepting them is an admin's job, so he passes these directions along:

1. Open the Grants or Programs page at platform.claude.com/settings/grants.
2. Click **Open Verification Portal**.
3. Follow the instructions titled "Accept the terms on Claude Platform on AWS."

A company on Claude Models on Google Cloud (Anthropic managed) enters the same way but follows the acceptance instructions written for that platform. Accepting the terms is only the opening step on either one. The Anthropic account team supplies the remaining setup steps.